**Predict the output: three endings for one Ruby streaming script**

This drill covers the stream helpers in the Anthropic Ruby SDK for the Claude API. Every variant starts from a fresh stream, opened with the model given as the Ruby symbol `:"claude-opus-5-6"`, `max_tokens: 64000` and a single user message:

```ruby
stream = client.messages.stream(
  model: :"claude-opus-5-6",
  max_tokens: 64000,
  messages: [{ role: "user", content: "Write a haiku" }]
)
```

Decide what each ending prints before reading the explanation under it.

**Ending A**

```ruby
stream.text.each { |text| print(text) }
```

The haiku appears piece by piece. `stream.text` is iterated with `.each`, and the block receives the text pieces of the streamed response.

**Ending B**

```ruby
message = stream.accumulated_message
puts message.usage.output_tokens
```

A single number is printed, and only after the stream has finished. `stream.accumulated_message` waits for the end of the stream before it returns the message. Final usage is on `message.usage`, and the content blocks are on `message.content`, which this ending does not print.

**Ending C**

```ruby
message = stream.accumulated_message
stream.text.each { |text| print(text) }
puts message.usage.output_tokens
```

The token count is printed and the haiku is not. The first line consumed the stream, meaning it was read through to its end, and `stream.text` yields nothing after that. Swapping the first two lines repairs the script: call `stream.text` first and `stream.accumulated_message` second.

Ending C is the pattern to search for when a Ruby program opens a stream and its `stream.text` block never runs. Check whether something above the loop, such as a call to `stream.accumulated_message`, has already consumed the stream.